**Design note: choosing between two mail servers for risk detection alerts**

Our self-hosted Claude Managed Agents server needs a mail server so that risk detection can email us when a daily check finds new high-risk sessions. We compared two internal candidates, Relay A and Relay B, on four requirements. Each one has a matching error in the server log and in the output of the `check-mail` command.

**Port.** Relay A is normally used on port `465`. The Managed Agents server flags that value with `mail.port: 465 is a port for TLS from the first byte`, and `587` is the port to use. Both relays were therefore judged on `587`.

**STARTTLS.** STARTTLS upgrades a mail connection to TLS after it opens. Relay A doesn't offer it, which leads to `the server does not offer the upgrade`. The remedy is a mail server or a port that does offer STARTTLS, and Relay B offers it on `587`.

**Sign-in form.** Relay B currently has neither `PLAIN` nor `LOGIN` sign-in turned on, so we expect `the server offers no sign-in form this sender can use`. That fix happens on the mail server: its owners turn on `PLAIN` or `LOGIN`.

**Host name.** Staff call Relay B `relayb`, but its certificate lists `smtp.example.com`. A `mail.host` value that isn't on the certificate produces `the certificate is not valid for the configured host`, so the short name won't do.

**Decision.** We use Relay B, with `mail.host` set to `smtp.example.com` and `mail.port` set to `587`. Its owners enable `PLAIN` or `LOGIN`, and we restart the Managed Agents server after saving the settings.